A wind farm operator's turbine-log summarizer already receives a machine identity from the company's SPIFFE system, in both certificate and token form. Its developer would like that identity to be what gets the service into the Claude API.

Workload Identity Federation (WIF) fits. It lets a SPIFFE workload authenticate with a JWT-SVID, the signed JSON Web Token form of its identity. The issuer can be SPIRE or any other SPIFFE-conformant implementation, as long as its JWT-SVIDs are OIDC-compatible.

The certificate form will not work: WIF accepts JWT-SVIDs only and does not take X.509-SVIDs. So the developer makes JWT-SVIDs available to the summarizer, requested with the audience `https://api.anthropic.com` and carrying `iss` and `iat`. With a federation issuer registered and a federation rule matching the SPIFFE ID, the summarizer presents its token to Anthropic's token-exchange endpoint.